**Code w/ Claude San Francisco 2026: The Event and Its Theme**

Code w/ Claude is the developer conference that Anthropic holds each year. According to Anthropic's recap dated May 12, 2026, the San Francisco edition ran for two days and gathered developers, engineers, and founders. The program consisted of keynotes, breakout sessions, and workshops, held with the teams that build Claude.

Anthropic gave its recap the title "Building on the AI exponential," and the title reflects the argument it drew from the event. In Anthropic's account, every session circled one shift, which has two parts. First, the distance between an idea and production software is narrowing. Second, the teams getting the most leverage are those designing for the AI exponential instead of reacting to it.

The subject matter was broad. Sessions ran from prompting and model selection to architecting skills and scaling AI-native engineering teams. Anthropic demonstrated these ideas in three formats: live coding sessions, deep-dives with customers, and hands-on tutorials showing what this way of working looked like at the time.

Two of Anthropic's co-founders appeared together at the event. Daniela Amodei, Co-founder and President, and Dario Amodei, Co-founder and CEO, took part in a fireside chat, which CPO Ami Vora moderated. Boris Cherny, the creator of Claude Code, also gave a presentation in San Francisco.